A team building a code-review bot on Claude Managed Agents wants the agent to know the house formatting rule from its very first run. Their workaround is pasting the rule into the opening message of every session.

A memory store fits: it is a collection of small text documents that persists across sessions and is mounted as a directory when attached to a session (public beta). The host application adds a file with `memories.create`, which is addressed by path. The store ID is the first positional argument, followed by `path` and `content`. In the Python SDK:

```python
mem = client.beta.memory_stores.memories.create(
    store.id,
    path="/preferences/formatting.md",
    content="Always use tabs, not spaces.",
)
```

The call creates a memory at `/preferences/formatting.md`, and the returned `mem.id` identifies it for later changes. Sessions created with this store in `resources[]` let the agent read the file with its ordinary file tools.